**Q: I'm new to all this and would like to hear from an actual company. Is it true that PayPal talks about its own Claude Cowork rollout in an Anthropic webinar?**

Yes, PayPal takes part in Anthropic's on-demand webinar "Deploying Claude Cowork across the Enterprise — with PayPal." In it, PayPal discusses how it is rolling Claude Cowork out across its teams. The company covers what is working, what it is watching, and how the enterprise controls have shaped its deployment plan. Those controls include role-based access controls, group-level spend caps, usage analytics, OpenTelemetry support, and granular admin controls over connectors and tools. The featured speaker from PayPal is Jarred Keneally, Senior Director of Product Management, AI Technology.